**Stopping or hiding a dream, by status (Claude API beta)**

A dream's status decides which action fits it. Dreams are the Claude API beta's asynchronous jobs that reorganize a memory store using past sessions. While one is still `pending` or `running`, it can be stopped:

```
POST /v1/dreams/{dream_id}/cancel
```

Once it is `completed`, `failed` or `canceled`, it can be kept out of the default list of dreams:

```
POST /v1/dreams/{dream_id}/archive
```

The first request is Cancel a Dream and the second is Archive a Dream.